# Questions and Answers: From Trend to Recommendation in the competitive-brief Skill

**What is the Trend Analysis Framework?**
It is a set of six questions in the competitive-brief skill of Anthropic's product-management plugin, asked of every trend identified. They cover what is changing, why now, who is affected, what the timeline is, what the implication is for our product strategy, and what competitors are doing in response.

**What can drive a trend, and over what period?**
Under "why now" the skill suggests technology, regulation, behavior and economics. For the timeline it offers three horizons: now, 1-2 years, or 3-5 years.

**What options follow for a significant trend?**
There are four. To Lead is to invest early and try to define the category or approach, which is high risk and high reward. Fast follow means waiting for early signals of customer demand and then moving quickly, with lower risk but more difficulty in differentiating. Monitor means tracking the trend with no investment yet and setting triggers for when to act. Ignore is an explicit decision that the trend is not relevant to your strategy, with the reasons documented.

**Is one option always best?**
No. The skill says the right response depends on your competitive position, your customer base, your resources and the speed at which the trend is moving.

**How does the brief present its conclusions?**
Claude is told to keep the strategic implications section concise and actionable, to give every section a clear header, and to put feature comparisons in tables. The skill regards the strategic implications, which it calls the "so what", as the most valuable part of competitive analysis and says they must not be skipped.